**Q: I heard that reminders to be thorough work better in the user's prompt than inside the skill file. Is that true?**

According to Anthropic's "The Complete Guide to Building Skills for Claude", yes. The guide lists model "laziness" among the common causes of Claude not following a loaded skill, and it suggests countering this with explicit encouragement, such as a "Performance Notes" section:

```
## Performance Notes
- Take your time to do this thoroughly
- Quality is more important than speed
- Do not skip validation steps
```

Right after this example, the guide notes that adding the text to user prompts is more effective than adding it to SKILL.md, the file that holds the skill's instructions.